A florist complains that a wedding marketplace sent her the same quote request twice. The marketplace's agent had contacted dozens of vendors in one job, using a tool that sends an email on every call.

The job was a workflow run in Claude Managed Agents (beta), one execution of a program that the agent writes to run many agents, each in its own session thread. A run can create more than one thread for the same piece of work, so two threads can each reach the same tool for the same vendor. The tools your agents call should therefore be safe to call twice.

The developer changes the tool to record each couple-and-vendor pair it has emailed. A repeat call finds the record, sends nothing, and returns the earlier outcome.